**Is a port-forward required to manage environment keys?**

A port-forward is needed only when you contact the self-hosted Claude Managed Agents server at `http://127.0.0.1:8400`. In that setup it has to stay up while the admin commands run. An operator who already reaches the server at a different address can go without it and hand that address to the admin CLI directly. Either address goes into the `-base-url` flag of `cma-server-admin`. A second flag, `-env`, identifies the environment by its ID, such as `env_01595EKxaaTTGwwY3kyXdtbs`.